**Q: I rewrote my tool definitions and they feel better. How do I actually check?**

Run an eval: a fixed set of test questions with known right answers, run against Claude and scored. It shows whether your new tool definitions for the Claude Messages API are better than the old ones.

To test tool selection, write questions your users would ask and label each with the right tool calls. Run the same questions once with the old set of tools and once with the new set, then compare the scores.

A Claude Academy demo recorded in September 2026 did this with 30 employee questions about projects, permits and billing. It ran them twice on Claude Sonnet 5 (`claude-sonnet-5`), once with each set of tools, so both scores came from the same model.